**Worked example: reviewing a Team Chat app against the Zoom plugin's security advice**

A developer has drafted a Zoom Team Chat integration and reviews it against the security best practices in the team-chat skill of the partner-built Zoom plugin for Claude (GitHub repository anthropics/knowledge-work-plugins). The review finds four problems.

1. *The handler reads fields from the webhook payload and acts on them directly.* A webhook payload is the data in a request sent to the app's endpoint. The plugin's advice is to regard it as untrusted input, so the developer adds validation that runs before any field is used.

2. *The webhook endpoint accepts requests without any cap.* Among its operational practices, the team-chat skill recommends rate limiting on the webhook endpoint, so the developer adds a limit on incoming requests.

3. *Refresh tokens are saved in plain text, and the app requests more OAuth scopes than it uses.* Refresh tokens let an app obtain new access tokens, and scopes are the permissions it requests. The plugin recommends secure storage with encryption at rest and least-privilege scopes. The developer encrypts the stored tokens and removes the unneeded scopes. The same OAuth advice says to rotate client secrets if they leak, so the developer notes that a leaked client secret (the app's confidential credential) is to be replaced.

4. *Log entries contain tokens and users' personal details but nothing to trace a request by.* This is the reverse of what the plugin recommends. Logs should carry request IDs and correlation IDs, the identifiers that tie related activity together, while avoiding tokens and PII (personally identifiable information). The developer adds both kinds of ID and strips the tokens and personal details from the log output.